An orchestra's lone IT administrator agrees to host storage in Google Cloud for a program-notes writing tool, then asks the vendor what exactly he is expected to run and who fixes errors.

For a customer-held Google Cloud Storage bucket in Enterprise Frontier Safeguards (EFS) on Claude Platform, the vendor's developer sends three things:

1. The Cloud Storage setup steps.
2. The Terraform file from the Claude Console.
3. The two `terraform` commands from the Console, which carry the orchestra's user profile ID.

The developer also sets the boundary. The administrator does only the Google Cloud steps, using the file and commands that he was given. The rest of the setup steps belong to the vendor, and he brings any failure to the vendor.